Survey answers arrive over six months at a city parks department, and an analyst sorts the free-text comments into themes with Claude Haiku 4.5 on the Claude API. She needs the same model to read the first comment and the last, and her script currently sends the short name `claude-haiku-4-5`.

That short name is a convenience alias, which points to the most recent dated snapshot for its minor version. Claude Platform guarantees that the model behind a model ID stays constant for the lifetime of the ID, but the guarantee stops short of aliases. For a Claude 4.5 model, the pinned form is the full ID with its snapshot date:

```text
claude-haiku-4-5-20251001
```

Swapping this string into the script fixes the model weights. The dated ID still has its own deprecation and retirement schedule, and the serving infrastructure around the weights can change.